Streaming, in a customer support chatbot built on Claude, means delivering the answer to the customer progressively while it is still being generated. Its benefit is a shorter perceived response time: the customer starts reading early and does not sit idle until the complete reply exists. When a support agent's responses can run long, implementing streaming can improve both user engagement and user satisfaction.